**Q: Someone told me that only the Opus 5 models can follow a JSON schema and that the 4.x ones were left out. True?**

That is mistaken. Structured outputs, the Claude Platform feature that makes Claude's response match a JSON schema sent with the request, are supported on seven Claude Opus models, and four of those belong to the 4.x series.

The 4.x models are `claude-opus-4-5-20251101`, `claude-opus-4-6`, `claude-opus-4-7` and `claude-opus-4-8`. The remaining three are `claude-opus-5`, `claude-opus-5-5` and `claude-opus-5-6`. Of the seven, `claude-opus-4-5-20251101` is the only one listed with a dated ID. A feedback classifier built on structured outputs can name any of these Opus models in its request.